**Q: I have a session running on my laptop in the Code tab of Claude Desktop, but when I open the Claude app on my phone it isn't there. What am I missing?**

The session probably isn't connected to Remote Control, the feature that makes a local or SSH session show up on your other devices. Once Remote Control connects it, the session appears in the session list at claude.ai/code and in the Claude apps on devices signed in to your claude.ai account, so confirm that your phone uses the same account. A session connects when you turn Remote Control on for it, or automatically as it starts if your settings call for that.